People used to editing text with the keys of the Vim editor could apply those habits to Claude Code's text input starting April 2, 2025. The feature was something to switch on, and Claude Code 0.2.34 offered two routes for doing so. One was `/config`, and the other was the command named after the editor, `/vim`.